"Two reps was too thin to decide on" heads a list of what one recorded support-desk run does not show. Running each task twice on the baseline and on the changed system failed to settle the question, and another 16 conversations were needed before the person decided. The write-up adds that "six reps is still a small number." The judgment belongs to the README of the as-tool example run in anthropics/single-agent-loop-kit.